Developers who want a Claude browser or desktop agent in a few lines of code need not write the component that operates the browser or desktop. Providers publish that component, called a driver, for the Anthropic SDK browser and computer toolsets (beta, Python and TypeScript). Begin with one of those. A custom driver, built on Playwright or another browser automation library, is the advanced route for cases the published drivers don't fit.